**My understanding is that "shadow mode" means the agent handles live cases but nobody acts on what it produces. Have I got that right?**

You have. In step 10 of Anthropic's forward deployed engineering (FDE) playbook, production shadow mode runs the agent on live cases alongside the current process, without acting on its outputs. Subject matter experts grade the agent and the current process on the same rubric. Agent errors are added to the golden dataset, the set of real eval cases, and the team keeps hillclimbing, or iteratively refining the agent against those cases.

The playbook credits shadow mode with three further benefits: it builds confidence before go-live, measures cost and latency, and surfaces integration problems that never appear in a test environment.